Asking what to make for dinner while walking is the example that Anthropic gives for talking with Claude from the wrist. The announcement puts it this way: "Start a new voice conversation or approve actions, like asking what to make for dinner while you walk." Both abilities, beginning voice conversations and approving actions, belong to Claude for Apple Watch.